**Adapting the Auto mode test to a Mantle deployment**

Two instructions in Claude Desktop's "Test Auto mode checks on one device" procedure apply differently on Amazon Bedrock Mantle. Advice in the results table to check a gateway points instead to your proxy, if you set one with a base URL key. One setting does nothing with this provider, so every instruction about it can be passed over: **Server-side Auto mode checks**.